A ferry operator describes its timetable assistant in a file and pushes that file from the command line after each review. With a newer Claude model approved, a teammate offers to flip the model with a quick one-off script and tidy up the file afterward.

The script would block the team's normal workflow. When `ant apply` manages an agent in Claude Managed Agents (beta), updating that agent by any other route makes the next `ant apply` refuse to run.

The model change therefore belongs in the agent's file. Write `model` there as an object that contains the new model's ID and each setting worth keeping, such as `effort`, `speed` or `inference_geo`, because a model update resets the settings that it omits. Prompt edits, and any change to the advisor model that the agent consults, go into the same update. Then run `ant apply`.